While moving a release check from a repository into company policy, platform engineer Nadia copied the entry as it stood, with the command `${CLAUDE_PROJECT_DIR}/.claude/hooks/release-gate.sh`. A reviewer flagged it. That path resolves to the engineer's own checkout, where anyone could rewrite the script to allow every call, even though the setting itself is locked.

A hook (a script that runs before Claude acts and can allow, ask or block) defined in Claude Code managed settings should name its script by absolute path, in a folder only an administrator can write to:

```json
{ "type": "command",
  "command": "/opt/example-corp/claude-hooks/release-gate.sh",
  "args": [],
  "onFailure": "block" }
```

This object goes in the `hooks` list of a `PreToolUse` entry; `onFailure` needs Claude Code 2.1.295 or later. The script still runs with the session's environment, which an engineer can change to alter its answer.